A logistics planner asks Claude Opus 5.6 to schedule delivery routes, and the response sometimes stops while Claude is still reasoning. The developer's idea is to grab the half-finished reasoning from the response and paste it into the next request so the work carries on.

That approach doesn't work with Resumable Messages turned on in the Claude API. A `thinking` block, which holds Claude's reasoning, is excluded from the response's `content` when it is unfinished. It carries no signature, and it can't be sent back in a later request.

The only way to continue that block is the Resumable Messages token. The planner should keep the token and continue with it, dropping the code that searches `content` for partial reasoning. An empty spot where the unfinished `thinking` block would sit is expected.